Touching and holding a chat is the gesture that changes its name or removes it in Anthropic's iOS app. A Claude Free or Claude Pro user begins in the chat list; when the side menu doesn't show the chat, "View all" or "Show more" is the thing to tap. The long press offers two choices in Claude for iOS, "Rename" and "Delete," and removal finishes only when "Delete" is tapped again at the confirmation prompt.